Parent directories in a nested `mount_path` are created automatically by Claude Managed Agents (beta). The `mount_path` field says where an uploaded file goes under the session's uploads directory, `/mnt/session/uploads/`, and it may name folders that are not there yet. With the Python resource entry below, the `src` folder is made as part of mounting, and the agent reads the file at `/mnt/session/uploads/src/main.py`.

```python
{"type": "file", "file_id": "file_ghi789", "mount_path": "/src/main.py"}
```